**Which of these survive in a `web_fetch` domain list on Claude Managed Agents: `https://example.com`, `example.com:443`, `*.example.com`, `example.com/*`, `example.com/`?**

Only the last one. Entries in `allowed_domains` and `blocked_domains` are plain hostnames, and a single trailing `/` is simply ignored. The other four fail for these reasons:

- `https://example.com` has a scheme.
- `example.com:443` has a port.
- `*.example.com` has a wildcard.
- `example.com/*` has a path, which a `web_fetch` domain cannot carry.

Replace each with `example.com`. You lose nothing by dropping the wildcard, since a listed domain already matches all of its subdomains. The scheme, port and wildcard rules hold for `web_search` lists too. Format violations return a 400 `invalid_request_error`.